**SDK Key and SDK Secret for Zoom SDK apps**

The SDK Key and the SDK Secret are the two credentials of a Zoom SDK app. According to the Marketplace reference in the Zoom plugin, a partner-built Claude plugin in Anthropic's `knowledge-work-plugins` repository, each has its own role in the JWT (JSON Web Token). The SDK Key is used in the JWT payload. The SDK Secret is used to sign the JWT and must be kept secret.